**How to run one click through Claude's computer use tool**

Anthropic's article "Best practices for computer and browser use with Claude" (May 13, 2026) includes quick-reference Python for the full trip from screenshot to click. There are three steps.

**1. Resize and encode.** A helper named `prepare_screenshot` resizes the capture with PIL's `Image.LANCZOS`, saves it as PNG and returns three values: the base64 string, the display width and the display height. Its active option is a fixed 1280x720, labeled "simple, reliable". A commented-out alternative calls a helper named `compute_max_api_fit`, which "maximizes fidelity".

```python
display_w, display_h = 1280, 720
resized = screenshot.resize((display_w, display_h), Image.LANCZOS)
buffer = io.BytesIO()
resized.save(buffer, format="PNG")
b64 = base64.standard_b64encode(buffer.getvalue()).decode()
```

**2. Send the request.** Put the text instruction ahead of the image, and give the tool the dimensions of the resized screenshot rather than those of the native screen.

```python
response = client.beta.messages.create(
    model="claude-sonnet-4-6",
    max_tokens=4096,
    betas=["computer-use-2025-11-24"],
    messages=[{
        "role": "user",
        "content": [
            {"type": "text", "text": "Click on the Submit button"},
            {"type": "image", "source": {"type": "base64", "media_type": "image/png", "data": b64}},
        ]
    }],
    tools=[{
        "type": "computer_20251124",
        "name": "computer",
        "display_width_px": display_w,
        "display_height_px": display_h,
    }],
)
```

**3. Map the answer back.** The API returns click coordinates in the space defined by `display_width_px` and `display_height_px`. Parsing them out of the response is left to your own code. The `scale_coordinates` helper then multiplies each coordinate by the ratio of screen size to display size and truncates the result to an integer:

```python
def scale_coordinates(api_x: int, api_y: int, display_w: int, display_h: int,
                      screen_w: int, screen_h: int) -> tuple[int, int]:
    screen_x = int(api_x * (screen_w / display_w))
    screen_y = int(api_y * (screen_h / display_h))
    return screen_x, screen_y
```

Execute the click at `screen_x`, `screen_y`. Anthropic warns that skipping this scaling, or declaring dimensions that differ from the image actually sent, leaves every click consistently offset.